**Q: I have no assessment data on this class yet. What does the k12-lesson-differentiation skill assume about my students in social studies?**

Without formative assessment data, the social studies reference in Anthropic's `k12-lesson-differentiation` skill falls back on three default tier profiles. Below-level students are assumed likely to have content vocabulary gaps and not yet to have internalized a sourcing routine, so they get a guided annotation frame plus a word bank. A guided annotation frame is a set of prompts such as SOAPS (Source, Occasion, Audience, Purpose, Subject). At-level students have core vocabulary mostly in place and apply sourcing and contextualization with prompting. Above-level students handle grade-level text independently, apply sourcing and contextualization with some independence, and are ready for corroboration or multi-source tasks.